**Q: I'm getting tired of explaining our house style every single time I ask for a draft. Is there a way to make Anthropic's Marketing plugin just know it?**

Put it in a local settings file. The Marketing plugin lets you configure three things there: your brand voice, your style guide and your target personas. With those configured, the output is personalized, and commands like `/draft-content` and `/brand-review` apply your brand standards automatically without prompting each time. `/draft-content` is the command that drafts content such as blog posts and landing pages, and `/brand-review` is the one that reviews content against your brand voice, style guide and messaging pillars.